**The model-requirement sentence and Learn more link in Claude for Outlook errors**

Claude for Outlook can add this to 400, 401, and 403 errors: "If this keeps happening, tell your administrator that Claude for Outlook needs Opus 4.7 or later, or Sonnet 5 or later." Those errors and 404 can also carry a Learn more link to Model availability. Either sign means Outlook has a list of model IDs for the connection and accepts none. The list holds the gateway's listed Claude models, the ID entered on "Enter model name", or, on Foundry direct, default-named deployments. An error showing neither sign can have the same cause.